**Q: For our key inventory, I listed all Security posture attestation data as covered by our customer-managed key from setup day onward. Accurate?**

That entry needs two corrections. First, customer-managed encryption keys (CMEK) cover only one of the two parts of a Security posture attestation. The comment, meaning the written answer saved with the attestation, is encrypted with your key. The fields, such as the control, value, dates, and attesting account, are stored by Anthropic but are not encrypted with your key. Second, setup day is not a reliable starting point, because your key might not take effect as soon as you set it up. Any comment saved before the key takes effect stays under Anthropic's key.